**`system_message_supported`**

In a `models.settings` entry on a self-hosted Claude Managed Agents server, `system_message_supported` says whether sessions on the model accept `system.message` events. Set it to `true` only after you confirm that your inference provider accepts a message with the `system` role on this model. If the provider refuses that message, every later turn of a session that received the event fails. Setting the field to `false` afterward doesn't fix such a session, and its turns continue to fail.